**Local sessions turned off by an administrator**

Local sessions in Claude Desktop's Code tab can be turned off by an administrator, and several things change when they are. New sessions default to the first SSH connection if one is configured. Trying to continue an existing local session brings a message that local sessions aren't available on this device. Selecting a saved local environment shows this error:

```
Couldn’t switch environments: the Local environment isn’t available anymore.
```

Choose an SSH or cloud environment instead, or contact your IT team.